**When Claude's financial results don't match what you meant**

Two analysts can read "strong performance" or "good companies" and picture different businesses. A prompt to Claude that uses such wording leaves the meaning open, and the companies that come back may miss the standard you had in mind. Replace the vague term with measurable cutoffs, for instance a P/E (price-to-earnings ratio) below 15. The remedy for an ambiguous request is to define your criteria explicitly with quantitative thresholds.